**Giving a neighboring team read access to our state so they can reuse some IDs. What else would they see?** *That state covers our Managed Agents resources, built with the Anthropic Terraform provider.*

Considerably more than IDs. State stores configured values in plain text, and for Managed Agents resources that includes:

- each agent's system prompt
- custom tool schemas
- memory content
- skill files whose text is written in the configuration as `content`

Anyone with read access to the state can read all of these. Marking them as sensitive wouldn't help here, since that hides values only from plan output.

A few things stay out. Vault credential secrets and a deployment's GitHub repository token are write-only and never stored, and a skill file given as `source` appears only as a hash.